**What retagging or moving a chat does to past cost**

Suppose a chat has usage counted under the cost code `CC-4410`, and a member later changes its tag. The past usage stays under `CC-4410`. Moving a chat or session into a claude.ai project, or out of one, also leaves past usage with its value, apart from some older usage that is an exception after a move. This is how chat and session tags behave in Usage and Cost Analytics API reports, which eligible Claude Enterprise organizations have in beta.